Having inherited two Go services at a concert-ticketing company, an engineer notices that both reach Claude through Amazon Bedrock but target different endpoints. The fan chat uses `bedrock-mantle`, and the nightly refund summarizer uses `bedrock-runtime`. The engineer wonders whether one setup snippet can be copied between them.

Both services share an import from the Anthropic Go SDK:

```go
import "github.com/anthropics/anthropic-sdk-go/v2/bedrock"
```

After that, the endpoint determines the function. For `bedrock-mantle`, the fan chat uses `bedrock.NewMantleClient`, which streams over SSE (server-sent events). For `bedrock-runtime`, which is the `InvokeModel` API, the summarizer uses either `bedrock.WithLoadDefaultConfig(ctx)` or `bedrock.WithConfig(cfg)`. The first of those takes a context, and the second takes a config value. The import line can be copied as it is, while the setup code has to match each service's endpoint.